**Reference: the four pillars of Intercom's Fin**

Intercom integrated Claude into Fin, its AI customer support agent, around four capabilities. Anthropic's case study of Intercom calls them the four pillars of high quality AI support.

**Knowledge.** Fin draws on a company's entire knowledge base to generate accurate answers about its products and services. Fergal Reid, Intercom's VP of AI, gave the contrast: "Previously, someone might spend 30 minutes searching through help articles. With Fin powered by Claude, they get their answer instantly." The case study reports response times falling from 30 minutes to seconds.

**Behavior.** Fin matches each business's communication style, holding a consistent tone of voice and following specific policies and procedures. Tone and answer length are customized per business, and Fin responds in over 45 languages. Personalized answer length and tone, policy-aware responses and sophisticated conversation analysis were among the capabilities that Intercom unlocked in collaboration with Anthropic, which also helped it optimize its implementation. Pedro Tabacof, Staff Machine Learning Scientist at Intercom, called that partnership excellent and credited very good solutions engineers who shared important expertise.

**Actions.** Beyond supplying information, Fin can act on a customer's behalf, for example by processing refunds or managing account changes. Tabacof attached a forecast to this pillar: "This capability to handle complex workflows autonomously will take us from 50% average resolution rates to potentially 80 or 90%." The higher range was his projection, not a measured average.

**Insights.** AI-generated analytics give a business visibility across its whole support operation, helping it keep quality consistent and find areas to improve.